A company may have only documents, with no transcripts, to build its brand guidelines from. The guideline template of Brand Voice, Tribe AI's plugin for Claude Cowork, calls for two changes in that case. One is a note in the generation metadata saying that only documents were available. The other is the removal of two sections, which are to be omitted whenever transcript data is unavailable: "Language That Works" and "Language to Avoid".